One draft is chatty, the next is stiff, and only some end by asking the reader to book a demo. Sofia writes marketing copy for business software, and her standing direction to Claude says only "Make it sound good."

That direction is her project instructions, the text that guides Claude in every conversation within a project in the Claude app. Vague instructions lead to inconsistent results, so they should be clear and specific about what she wants. In the project's "Instructions" panel, Sofia can write:

```
This project is for creating marketing content for our B2B software product.
Use a professional but conversational tone. Avoid jargon when possible.
Always include a call-to-action at the end of marketing copy.
```

After she clicks "Save instructions", the text applies to every chat in the project and works alongside any user preferences she has set.